**Saving usage while scheduled tasks drive a session**

After 8 consecutive turns launched by scheduled or background tasks, Claude Code cuts back on one source of usage, and it keeps doing so until the user returns to the terminal or presses a key. What refreshes less frequently is the terminal's prompt suggestions, a change made in version 2.1.325 on November 13, 2026.